**Reanalyzing a public yeast RNA-seq study end to end**

Going from a GEO ID to an nf-core/rnaseq run takes three `sra_geo_fetch.py` commands (`info`, `download -i` and `samplesheet`) followed by one `nextflow run` command. At the interactive download menu the paired-end RNA-Seq samples are selected, and the pipeline uses the yeast genome R64-1-1. The nextflow-development skill in Anthropic's bio-research plugin demonstrates this sequence on study GSE110004.

```bash
python scripts/sra_geo_fetch.py info GSE110004
python scripts/sra_geo_fetch.py download GSE110004 -o ./fastq -i
# Select option [1] for RNA-Seq paired-end samples
python scripts/sra_geo_fetch.py samplesheet GSE110004 \
    --fastq-dir ./fastq \
    -o samplesheet.csv
nextflow run nf-core/rnaseq \
    --input samplesheet.csv \
    --outdir results \
    --genome R64-1-1 \
    -profile docker
```